`/api/v2/inline-comments` is the Confluence Cloud endpoint for inline comments, the kind anchored to highlighted text, and it accepts `GET` and `POST`. According to the confluence-api skill in Anthropic's claude-tag-plugins repository, the POST body includes an `inlineCommentProperties` object with three fields. A separate per-page endpoint lists one page's inline comments and takes a `resolution-status` param whose values are `open`, `resolved` and `dangling`.

```
GET/POST /api/v2/inline-comments
inlineCommentProperties: {"textSelection","textSelectionMatchCount","textSelectionMatchIndex"}

GET /api/v2/pages/{id}/inline-comments
```